**I'm new to the Claude for Manufacturing plugin, and one thing puzzles me. My account has my name on it already, so why does Claude bother asking me who approved something instead of just reading it from there?**

The plugin's shared reply rules give the reason directly: the person at the keyboard is often not the person whose name belongs on a quote release or a supplier award. Someone may be typing the request while a different person is the one saying yes to releasing the quote. Reading the name from the session account, an email address or the operating-system user would record whoever happens to be operating the session. For that reason the approver's name is asked and never inferred, and the record carries the name the person gave.